After Kofi annotated an argument of his shipping-quote tool with the header name `"Bad Header"`, the tool disappeared from a client's tool list with no explanation.

The client was following MCP's SEP-2243. Under it, an `x-mcp-header` annotation asks a Streamable HTTP client to mirror an argument into an `Mcp-Param-*` request header, and a conforming client MUST drop any tool with an invalid annotation from `tools/list`. The space in `"Bad Header"` makes the name an invalid RFC 9110 token.

The MCP Inspector shows why a tool was dropped instead of silently hiding it. In the **Tools** tab, the tool appears struck through in the sidebar under an "Excluded (SEP-2243)" divider, and hovering over it reveals the reason. Kofi can compare with `test-servers/configs/xmcpheader-modern-http.json` from the Inspector repository, where `invalid_header_tool` is listed under that divider.